When many end customers send Claude API traffic through one platform, Anthropic needs a way to tell whose requests are whose, including which ones are the platform's own. With that separation, a ban or restriction can target one customer's profile. The feature that provides it is the user profile: each request made on an end customer's behalf carries that customer's user profile ID. Create the profile first, since an enrollment link to Anthropic's Verification Portal can only be made for an existing one.